In early December 2026, a neuroscience lab technician copied his projects to his online account, then spent another week analyzing recordings in the old desktop program. That final week is missing online. Work done in the standalone Claude Science app after its projects were added to Claude isn't added automatically.

To bring it over, he adds his work again: on the computer where he used the app, he quits it if it's open, goes to claude.ai/move-claude-science, and chooses the projects. There is an exception. Adding again doesn't bring the newer work over if he has since shared, upgraded, or archived the project in Claude. Access to the standalone app isn't needed for this, although organizations with HIPAA compliance enabled can't add work after March 31, 2027.